**Q: Where does Claude for Manufacturing get the time zone for ERP timestamps? We may move from NetSuite to Infor M3, so I'd like both answers.**

The plugin's consolidated-dataset contract requires an `as_of` timestamp with a zone on every row, and the `data-consolidate` skill finds the zone differently for each ERP.

- **NetSuite:** a record gives a date and time. The zone comes from the account's company preference or, failing that, from the source-clock row for NetSuite in the `## Plant context` block, the plant's profile.
- **Infor M3:** the zone is the server clock (`ARS200MI_ServerTimeZone`), or the source-clock row for M3.

Where neither is available for a record, the skill does not invent a zone. It marks the row date-only and flags it.